If a Claude API connection error remains after you have reviewed your firewall, network settings and VPN, you can ask Anthropic's Support team for more help. One route is through the Claude Help Center: look to the bottom right and click the message icon there. A second route starts in a Claude Console account, where clicking your initials leads to "Get help."